Hiro programs mills at a tooling shop and helps the estimator time cuts. One week the CAM software is not connected; another week it is, but the shop's own cutting data has never been loaded. He asks what each gap does to the hours.

The quote-build skill in the Claude for Manufacturing plugin treats them separately. If Autodesk Fusion, or its Manufacturing workspace, is unavailable, the skill uses the feature path only, the internal sheet says so, and no toolpath check is claimed. If plant cutting data is missing, the CAM path runs on library feeds, labelled `fusion_default`, at rung 4, the first-principles rung of the hours ladder. The feature path cannot time a cut without that data, so such an operation is rung 4 as well.